**Q: Claude Code's cleanup event shows `transcripts_deleted` and `session_files_deleted` with different numbers. Aren't they the same thing?**

They measure different sets of files. On the `claude_code.retention_sweep` OpenTelemetry event (Claude Code v2.1.227 or later), which reports on the sweep that removes data older than `cleanupPeriodDays`, `transcripts_deleted` is the narrower count. It covers only session transcripts, meaning the top-level `~/.claude/projects/*/*.jsonl` files that were deleted.

`session_files_deleted` is broader. It counts everything the session-files sweep removed: the transcripts themselves along with per-session companion files such as sidecars, recordings, and tool results. Since transcripts are already part of that number, adding the two together would count them twice. Both counts appear only when `result` is `"complete"`.